The GrowSurf plugin for Claude, which builds and manages GrowSurf referral and affiliate programs, also gives installation guidance. Its Claude marketplace listing names three platforms for that guidance: web, iOS, and Android. The guidance is offered alongside the plugin's program features, which include configuring rewards, managing participants and reading analytics.